"Please use your tools." That is the whole reminder a developer sends to a Haiku-based agent that writes infrastructure configuration, and she wants wording aimed at the real goal: a check-in with the stronger model before the design is locked.

Her agent uses the beta advisor tool (header `advisor-tool-2026-03-01`), where a fast executor model consults a higher-intelligence advisor model. Anthropic's example reminder, called a nudge, reads as follows in Python:

```python
NUDGE_TEXT = (
    "You have not consulted the advisor yet. If the task has a non-obvious "
    "design decision or a failure mode you haven't ruled out, call advisor "
    "now before committing to an approach."
)
```

The text states that no consult has happened, names two conditions that warrant one, and asks for the call before commitment. It goes out as its own user message, only if the advisor hasn't been called. Opus executors should not receive it, and neither should agents whose system prompt urges restraint with the advisor.